A traceback appears in the terminal of a chess club's site maintainer: the background deploy raised `ValueError: branch is required`. The thread dies, yet the program never reaches the end of the agent's turn.

In Claude Managed Agents (beta, `managed-agents-2026-04-01`), a custom tool call stays open until it has a result. A crash that skips the send leaves the call waiting on the client. The fix is to catch the exception and send a `user.custom_tool_result` on both paths. In Python, with `run_deploy` as the maintainer's own code:

```python
def deploy(call_id: str, tool_input: dict[str, object]) -> None:
    try:
        text, is_error = run_deploy(tool_input), False
    except Exception as error:
        text, is_error = f"Deploy failed: {error}", True
    client.beta.sessions.events.send(
        session_id,
        events=[
            {
                "type": "user.custom_tool_result",
                "custom_tool_use_id": call_id,
                "content": [{"type": "text", "text": text}],
                "is_error": is_error,
            },
        ],
    )
```